Amara, a hobbyist building a recipe website, wants to look over her privacy choices before she continues using Claude Code. When she tries from inside the tool, she gets this instead:

```
Unable to fetch your privacy settings at this time
```

She tries again a few minutes later and starts to wonder whether she has to reinstall.

There is a more direct route. When Claude Code shows this message, the privacy settings are available on claude.ai. Amara opens a browser and goes to https://claude.ai/settings/data-privacy-controls, where she can reach them without waiting for Claude Code to fetch them.

The same step applies whether the message appears in the Claude Code CLI, the Desktop app or a cloud session, because all three wrap the same Claude Code CLI.